**Delete commands in Claude Code's vim NORMAL mode**

Claude Code's vim editor mode, turned on through `/config` → Editor mode, gives the prompt input a family of NORMAL-mode delete commands. `x` removes a character, `dd` the line, and `D` everything to the end of the line. `dw`, `de` and `db` delete a word, to the end of a word, and back. `dj` and `dk` remove the current line plus the one below or above, while `dgg` and `dG` reach the first or last line. On the current line, `df{char}` deletes through the next `{char}` and `dt{char}` stops before it.